An exception from one or more GPL conditions works differently depending on how much of the Program it covers. When it covers the whole Program, it counts as part of the License, as far as applicable law makes it valid. When it covers only a part, that part can be used separately under the exception, while the License alone continues to govern the entire Program. Section 7 of the GNU General Public License v3.0, reproduced for FFmpeg 7.0.2 in the third-party notices of anthropics/skills, calls terms of this kind "additional permissions".